**Q: My Zoom Cobrowse session is broken and the browser is showing ad blocker warnings. That must be the root cause, so I should start there?**

Not yet. The Cobrowse preflight runbook in the partner-built Zoom plugin (anthropics/knowledge-work-plugins) says: "Do not treat extension/adblock warnings as root cause until API/session checks fail." Run the API and session checks before blaming a browser extension. The runbook's preflight covers whether the customer and agent roles are set up, whether the PIN comes from the customer SDK's `pincode_updated` event, whether the JWT claim names are exact, and whether the customer session starts before the agent joins. It also has quick checks on the backend config endpoint and on the customer and agent pages.